A team running warehouse inventory agents on Kubernetes has a script that upgrades all of its Helm charts together. They have just restored the database, and several agents still need to be frozen again.

That script is the wrong tool here. On self-hosted Claude Managed Agents, upgrading the sandbox chart starts sandboxes, and they must stay off until the pauses that the restore undid are repeated. The team runs `helm upgrade` on the server chart only and leaves the sandbox chart for later.

Two cases need attention. With autoscaling, the usual `helm upgrade` doesn't start stopped servers, so the team follows the separate two-step procedure called "Autoscaled servers" to start them. And if `helm upgrade` fails although the servers are ready, the team fixes that failure before continuing with the restore.